A data engineer at a telecom retailer is loading Claude numbers into the company warehouse. One table should show how widely staff have taken Claude up, and another should show token consumption and cost. She assumes that two sources mean two permissions and drafts a request for both.

One scope is enough. On an Enterprise Admin API key, `read:analytics` reads reports from two APIs. The Claude Enterprise Analytics API provides engagement, adoption, cost, and usage reports. The Usage and Cost Analytics API provides token usage and cost reports.

If the warehouse later needs members' spend limits too, one key can hold scopes from several APIs, such as `read:analytics` together with `read:spend_limits`. The audit scope `read:org_audit` is no substitute, since it doesn't cover the analytics APIs. The primary owner selects `read:analytics`.